**The `$ARGUMENTS` placeholder**

`$ARGUMENTS` is the placeholder that the example-command skill uses for the arguments a user invoked it with. The skill belongs to the Claude Code example-plugin in Anthropic's `anthropics/claude-plugins-official` repository. The placeholder appears in the body of `SKILL.md`, below the frontmatter, under a heading named "Arguments":

```markdown
## Arguments

The user invoked this with: $ARGUMENTS
```